**Code review: file access in a Python self-hosted worker**

The change under review upgrades the SDK in a Python worker that executes tools for a self-hosted Claude Managed Agents environment. The worker uses `AgentToolContext`, the object that sets the working directory and path limits for the built-in tools. The author passes `unrestricted_paths` so that the agent can reach a shared data directory, and the description says that path limits "lock the agent inside the workdir."

**Comment 1, blocking.** `unrestricted_paths` is no longer accepted, and supplying it raises. Name the shared data directory in `allowed_roots` instead.

**Comment 2.** Consider what the agent should do there. `read`, `write`, `edit`, `glob` and `grep` may touch the working directory and whatever `allowed_roots` lists. If the data is reference material, also put it under `read_only_roots`, where `write` and `edit` refuse to act. The TypeScript names are `allowedRoots` and `readOnlyRoots`, and Go uses `AllowedRoots` and `ReadOnlyRoots`.

**Comment 3.** The description overstates the protection. These lists are a guardrail for the five file tools alone. `bash` is not subject to them, so a directory that `edit` refuses is not thereby shielded from a shell command. Please reword the description.

**Comment 4, for later.** When sessions run through `EnvironmentWorker`, memory store directories need no manual entries, since the worker adds the session's store directories to the lists itself.

**Comment 5.** The patch builds the context with only `workdir`. Use the form `AgentToolContext(workdir=, client=, session_id=)`, because `client` and `session_id` are what let it download the agent's skills into `{workdir}/skills/<name>/` ahead of the first tool call. The SDK marks those files executable. A hand-written downloader would have to set permissions itself.